Priya maintains a Python library with two other volunteers, and pull requests sit for days because nobody has time to look for bugs in them. She wants a worked example of AI agents doing that job before she builds anything.

The anthropics/claude-cookbooks repository has one: "Unblocking code review with the Claude Agent SDK". It is a standalone recipe, meaning it lives in its own directory with its notebook and any supporting files. The notebook is at `claude_agent_sdk/pr_review_crew/pr_review_crew.ipynb`. It puts a team of agents on a pull request and follows one pull request through three steps: finding bugs, proving them and fixing them.

To get the notebook, Priya clones the repository and sets up its environment:

```
git clone https://github.com/anthropics/claude-cookbooks.git
cd claude-cookbooks/claude_agent_sdk
uv sync
```